**Can Google Drive tell me when something changes, or do I have to keep asking?**

It can notify you. The Google Drive API v3 has `POST /changes/watch`, which sets up push notifications for the changes feed, according to the endpoint reference in the google-drive plugin of the anthropics/claude-tag-plugins repository. The changes feed is the cursor-based log of every modification visible to the user, and `GET /changes` is the call that fetches entries from it since a given cursor. The reference lists a separate endpoint that takes a file ID, `POST /files/{fileId}/watch`, which subscribes to changes through a push channel and needs a publicly reachable webhook.